To run autonomously, an agent in Claude Managed Agents needs an environment, credentials and initial events, and it may also have a schedule, which is optional. The object that ties an agent to these things is called a deployment, meaning a configured instance of that agent. Teams that manage Claude Managed Agents resources as code declare one with the Anthropic Terraform provider, using the resource type `anthropic_beta_deployment`.